`"billing_error"` and `"permission_error"` are two Claude API error types with separate HTTP status codes. `"billing_error"` is a 402 and signals a billing or payment problem. `"permission_error"` is a 403 and means the action is not allowed for the credential that was used. Neither is retryable. The Claude SDKs return these strings through the error's `.type` accessor (`.errorType()` in Java, `.Type()` in Go).